The AccuWeather® plugin for Claude covers more than forecasts for a person's own area. According to its Claude marketplace listing, users can search any location worldwide. The listing also says the plugin lets users explore historical weather data and climate normals, so past weather is within its scope as well as upcoming conditions.